**What's switched off out of the box in Claude for Education?**

*Quick one: which capabilities start disabled on Claude for Education?*

Three of them: Primary Owner Data Exports, the Audit Log and Thumbs Feedback. All three are disabled by default, which reflects Anthropic's default approach to Claude for Education. The Primary Owner named in the first item is the person your university's organization designates to manage accounts and their associated data. Keep in mind that these are defaults. Anthropic recognizes that universities may have legitimate needs to access data, and in those situations the Primary Owner has to reach out to Anthropic support to request and enable access.